`SELF_HOSTED_AGENT_PROXY_EXTRA_ALLOWED_ORG_IDS` is an environment variable of Claude Code's self-hosted Agent Proxy. It holds comma-separated IDs of other Anthropic organizations whose API keys programs in sessions can use. Add each organization's full ID (a UUID) on every copy of the proxy, then restart the proxy.

```
SELF_HOSTED_AGENT_PROXY_EXTRA_ALLOWED_ORG_IDS=<first-org-uuid>,<second-org-uuid>
```

Every session behind the proxy can send data to a listed organization, so the list should contain only organizations you control.